**Matching hook calls to OpenTelemetry events (TypeScript Agent SDK)**

A hook call in the TypeScript Agent SDK can be tied to the OpenTelemetry events for the same user prompt, because the hook input carries the UUID found in those events' `prompt.id` attribute. Two conditions apply: Claude Code must be v2.1.196 or later, and the value doesn't exist before the first user input. The UUID identifies the prompt being processed at that moment, and hooks read it from the optional `prompt_id` field.

```typescript
function samePrompt(input: HookInput, otelPromptId: string) {
  return input.prompt_id === otelPromptId; // otelPromptId is an event's prompt.id
}
```